Priya has just become engineering manager at a logistics startup. Her director asks her to map where AI could help "across the whole process," and she isn't sure what the whole process includes. Her sketch has two boxes, one for writing code and one for shipping it.

The frame she needs is the software development lifecycle (SDLC), the process that takes software from idea to production. Claude Academy's AI-native SDLC playbook notes that most organizations run some version of the same six stages: planning, design, building, testing, deploying and maintaining software. Priya can redraw her map with those six boxes and write down how her team handles each today. The playbook compares a traditional approach with a Claude-supported one for each of the six, so her map will line up with its guidance stage by stage.